# Design note: where to put configuration for Claude Code agent view sessions

Agent view (`claude agents`, in research preview) dispatches background sessions in Claude Code. A supervisor process hosts those sessions and may stop and restart their processes. Configuration can arrive through flags or settings, and the route affects how it behaves later.

**Flags flow down to sessions.** Agent view accepts the configuration flags that `claude` uses for settings, plugins, MCP servers and additional directories, and passes all of them to the sessions it dispatches. It applies `--settings`, `--setting-sources` and `--plugin-dir` to itself as well.

**What a session carries, it keeps.** Across a supervisor restart, a session retains its configuration flags, permission mode, model and effort, including values changed mid-session through `/model` or `/effort`.

**Effort can be fixed or read from settings.** Effort chosen with `--effort` or `/effort` persists as chosen. When effort comes from the `effortLevel` key or a `modelSettings` entry, Claude Code rereads settings each time it starts a process for the session. Editing the saved effort in `settings.json` then reaches sessions backgrounded with `←` or `/bg`, along with their later restarts.

**MCP servers can be named at launch.** With `--strict-mcp-config`, servers configured in places such as `.mcp.json` are skipped and the ones passed through `--mcp-config` load. Its behavior under a managed MCP file is a separate case.

```bash
claude --settings ./ci-settings.json agents \
  --mcp-config ./servers.json --strict-mcp-config --effort high
```

**Flag order matters for two flags.** `--settings` sits before `agents` here, which is allowed, as it is for `--setting-sources` and `--plugin-dir`. `--mcp-config` and `--add-dir` belong after `agents`; placed earlier, either one makes `claude agents --json` fail with `unknown option`.